Worry sets in for the developer of a marathon-training planner: the admin sign-in steps had him remove his API key variable, and a dev server is running from another terminal. Did it lose its key?

It didn't. In an `ant` CLI admin session, `unset ANTHROPIC_API_KEY` and the `export` of `ANTHROPIC_AUTH_TOKEN` change environment variables only in the shell where they ran.

Undoing them is just as local. Closing that shell is enough. To go on working in it, he removes the token and sets his key again, since he uses one:

```bash
unset ANTHROPIC_AUTH_TOKEN
export ANTHROPIC_API_KEY=sk-ant-api03-...
```

The active profile is a separate matter. `ant auth login --profile admin --admin` made `admin` active for his other shells too, so he also switches back, with `ant profile activate default` if `default` was active before.